# Questions and answers: arguments to `/ship` and `/steward` in Claude Code

`/ship` opens a pull request when the branch has none, reviews the change, and begins a watch, in which Claude works on checks and feedback. `/steward` skips the review on an open pull request. Some of their arguments depend on the code host. GitHub needs Claude Code v2.1.333 or later, and the other hosts need v2.1.348 or later.

**How do I get a deeper review?**
Type `/ship xhigh` or `/ship max`. The default is `high`, and `low` and `medium` sit below it. The effort level belongs to `/ship` alone.

**Does argument order matter?**
Yes. Put the effort level ahead of anything else, as in `/ship low +my-lint-bot`.

**Can I point a command at a particular pull request?**
On GitHub, both commands accept a number such as `41` or the pull request's URL. To have it watched, it must be your own pull request and you must have its branch checked out.

**How does Claude read a bot's comments too?**
Prefix the bot's name with a plus sign, in the form `+botname`, on either command. Add only bots that you trust, since comments can lead Claude to run commands and push.

**My change targets `develop`. How do I say so?**
On GitLab, Bitbucket, and Azure DevOps, a remote and branch such as `origin/develop` names the base branch for either command. You have to be on a branch other than the default branch when you type it.

**What about my company's own server?**
Passing the repository's web address to `/ship` or `/steward` connects a self-hosted GitLab or Bitbucket server.